**Q: In claude-for-legal, which setup answers are shared across plugins and which stay with each plugin?**

The cold-start interview of the legal-builder-hub plugin, in Anthropic's anthropics/claude-for-legal repository, draws the line explicitly. The shared company profile, stored at `~/.claude/plugins/config/claude-for-legal/company-profile.md`, holds the practice setting, company name, industry, what the company sells, size, jurisdictions, regulators, risk appetite and escalation names. If that profile exists, those questions should not be asked again. Plugin-specific questions stay per-plugin. The skill gives playbook positions, review framework, house style and supervision model as examples of that second group.